Claude Fable 5.2 was run at its default Messages API effort on Anthropic's internal repository-task benchmark under three `max_tokens` values (the limit on one response). At 16,384, the cap ended 85% of attempts, and 20.3% of tasks were solved at $27.96 USD per solved task. At 64,000, it ended 2%, with 77.4% solved at $24.42 USD. At 128,000, it ended none, with 78.2% solved at $24.52 USD. Costs are at list prices. Under a higher cap only 1.7% of turns passed 16,384 tokens, but one long turn ends the whole attempt.